During an audit of a veterinary clinic's appointment-reminder agent, an engineer finds that the Go service creating its sandbox passes a name and a cloud type and says nothing about outbound traffic. The author expected silence to mean a closed network.

Claude Managed Agents (beta) gives no such guarantee: an environment create request that omits `networking` might get `unrestricted` networking. The field, spelled `Networking` in the Go and C# SDKs, belongs in every create request. Its recommended type is `limited`, with `allowed_hosts` (Go and C#: `AllowedHosts`) naming only the hosts the agent needs.

In Python the explicit form looks like this:

```python
environment = client.beta.environments.create(
    name="reminder-agent",
    config={
        "type": "cloud",
        "networking": {
            "type": "limited",
            "allowed_hosts": ["clinic.example.com"],
        },
    },
)
```

These limits apply to cloud environments; a self-hosted sandbox needs equivalent rules in your own firewall.